A vintage postcard marketplace has 250,000 listings to tag with Claude. Its developer intends to send everything as a single bulk job from Go, then collect the answers at the next quarterly import, about three months later.

Both parts of the plan hit limits of the Message Batches API on Claude Platform, which processes Messages API requests asynchronously.

First, one batch holds up to 100,000 requests or 256 MB. The 250,000 listings need at least three batches, and more if the postcard images push a batch past the size cap. The code that splits the work should track both the count and the bytes.

Second, results are available for 29 days, and the clock starts when the batch is created, not when it finishes. Three months is too late. The program should read results with the Go SDK's `client.Messages.Batches.ResultsStreaming` once processing has ended and store them in the marketplace's own database.